**Q: Can I tell ahead of time whether the host allows screen sharing, before calling `startShareScreen` in the Zoom Video SDK for Web?**

Yes. The `ScreenShareManager` example in the Zoom plugin's screen-share guide makes two checks on the media stream before it starts sharing. First it calls `getSharePrivilege()`, and it treats a return value of 0 as the host having disabled sharing. Then it calls `isShareLocked()`, where true means the host has locked sharing. Either condition makes the example throw an error rather than attempt the share:

```javascript
const privilege = this.stream.getSharePrivilege();
if (privilege === 0) {
  throw new Error('Sharing not allowed - host has disabled it');
}

if (this.stream.isShareLocked()) {
  throw new Error('Sharing is locked by host');
}
```

Only after both checks pass does it call `startShareScreen`.